**Telling the Claude API which file to download**

To pick the file that a download request should return, put the File's ID, a string, into the URL path. The Claude API's Download File endpoint (beta Files API) has exactly one path parameter for this purpose, and it is named `file_id`. In the curl command below, the shell variable `$FILE_ID` supplies that value.

```bash
curl https://api.anthropic.com/v1/files/$FILE_ID/content \
    -H 'anthropic-version: 2026-10-21' \
    -H "Authorization: Bearer $ANTHROPIC_API_KEY"
```